**Decision guide: adding Claude Tag to a channel after the August 2026 update**

Claude Tag is Anthropic's product for placing Claude in a Slack channel. On August 13, 2026, Anthropic updated it to read context across the whole channel when deciding whether to respond unprompted. These questions help a team weigh what that means for them.

**Is our plan eligible?** Claude Tag is available for Claude Teams and Enterprise customers. The context update was live across Claude Tag on August 13, 2026.

**Will the extra context cost more or use up our limits?** At the time of the announcement, Anthropic said the update carried no additional cost. The company acknowledged that Claude Tag's usage rises when it holds more context, and stated that this additional context is not counted toward usage or spend limits on any plan.

**Will it clutter the channel?** Anthropic's stated view is that "an annoying agent is worse than an unhelpful one." Claude Tag was built to speak only when useful, which for most messages in most channels means staying silent.

**What if we want it quieter?** There are two routes. The team can tell Claude in plain language, for example "Never respond here unless someone tags you." Alternatively, any member can turn "Respond automatically" off so that Claude speaks in the channel only when tagged.

**What if we want it more involved in one area?** A plain-language instruction covers that as well, such as "Feel free to jump in on anything about the deploy pipeline."